`pattern`, the regex keyword in Claude structured outputs schemas, lacks four features. It doesn't support backreferences to groups (`\1`, `\2`), lookahead or lookbehind assertions (`(?=...)`, `(?!...)`), word boundaries (`\b`, `\B`), or complex `{n,m}` quantifiers with large ranges. Simple regex patterns work well, while complex ones might result in 400 errors. Some rules differ on Claude 5.5 and earlier models. The backreference makes this pattern unsupported:

```json
{ "type": "string", "pattern": "^(\\w)\\1$" }
```